Every minute, a cron job at a real-estate listings company polls its agent sessions to see which have finished, and custom glue code passes work between a photo-captioning agent and a pricing agent. The company runs Claude Managed Agents on Claude Platform on AWS, which provides the Claude API with AWS billing and IAM authentication.

The May 29, 2026 release brought three Claude Managed Agents features to that platform. Webhooks, whose event types include session lifecycle events, can replace the polling job. Multiagent orchestration addresses the hand-built coordination between the two agents. Self-hosted sandboxes, an alternative to running tool execution in Anthropic's infrastructure, arrived too. The release included new IAM actions and a managed policy named `AnthropicSelfHostedEnvironmentAccess`, so the company's AWS administrator should review the IAM actions for Claude Platform on AWS before the team adopts these features.